Kenji runs background jobs that consolidate memory on the Claude Platform, and he suspects some of them are being stopped partway. His own notes only list the ones he started.

Such an asynchronous memory-consolidation job is called a Dream, and the Claude Compliance API follows Dreams in its activity feed at `GET /v1/compliance/activities`. Three activity types describe them. A new Dream produces `platform_dream_created`. One that is cancelled before it completes produces `platform_dream_cancelled`. Archiving a Dream produces `platform_dream_archived`.

For his question, Kenji requests the creations and the cancellations together:

```
GET /v1/compliance/activities?activity_types[]=platform_dream_created&activity_types[]=platform_dream_cancelled
```

Matching entries on `dream_id` shows which jobs were cut short, and the `actor` on each cancellation shows who stopped it.